Three routes install the `ant` CLI, Anthropic's command-line client for the Claude API. The curl install script serves macOS, Linux and WSL (Windows Subsystem for Linux). Homebrew is for macOS. A source build uses `go install`. The Homebrew route and the follow-up check look like this:

```bash
brew install anthropics/tap/ant
ant --version
```

Whichever route was taken, `ant --version` is the command that confirms the installation.